At Noor's company, applications reach Claude through a gateway that signs in to Google Cloud on their behalf. Her TypeScript app has no Google credentials of its own, and she doesn't want the client trying to attach a token.

The `AnthropicGoogleCloud` client from `@anthropic-ai/google-cloud-sdk`, the SDK for Claude Models on Google Cloud (Anthropic managed), has a `skipAuth` option for gateways or proxies that authenticate upstream. With it set, the client skips the Google bearer token. Noor points `baseURL` at the gateway, and because the base URL is explicit, no `workspaceId` is needed:

```ts
const client = new AnthropicGoogleCloud({
  baseURL: 'https://my-proxy.example.com',
  skipAuth: true,
});
```

The address could come from `ANTHROPIC_GOOGLE_CLOUD_BASE_URL`, but `skipAuth` has no environment variable and must be set in the constructor.